A retailer with negotiated discounts runs a price-monitoring agent. The finance analyst is puzzled: a run paused at its $25.00 limit, yet the billed amount for that run came out lower. She suspects the limit fired early.

It fired correctly. A Claude Managed Agents session budget is compared against the session's list cost, which is its consumption priced at public rates. Three things count toward it: model tokens at each served model's list price, web searches at $10 per 1,000, and session running time at $0.08/hour.

List cost is not the contracted price. With negotiated discounts, the session still reaches its cap when the list-price total does, and billed spend may be lower. When the team picks a value for `max_list_cost`, it should estimate in list-price terms, including searches and running hours. For example, 500 web searches add $5 toward the cap regardless of the retailer's contract.